**Where Claude Code reads `forceLoginGatewayUrl`**

`forceLoginGatewayUrl`, the setting that gives the `/login` Cloud gateway screen its address, has user-or-managed scope. Claude Code takes it from a managed source on the machine: `managed-settings.json`, the macOS plist, the Windows HKLM registry, or a policy helper. If the machine has none of those sources, Claude Code v2.1.295 or later also accepts the key from user settings (`~/.claude/settings.json`). Two locations have no effect for this key: the Windows HKCU registry and server-managed settings.